The recommended application order for Claude API cost levers runs in three stages: free wins first, then effort and budgets, then model choice. Free wins are changes such as prompt caching, token hygiene and batch processing that lower spend without lowering output quality. Effort, budgets and model choice are tradeoffs that exchange cost for intelligence. A shortlist ranked by expected savings has a separate job. It decides which levers are worth a change at all and where the evaluation budget is spent, but it does not set the sequence in which the chosen levers are applied.